A design engineer keeps her team's components and mockups in step from her terminal, and she wonders what stops working when the old site goes away. After standalone Claude Design (claude.ai/design) closes on December 14, 2026, its projects can't be read or changed through its MCP server, a `/design-login` sign-in, or `/design-sync`.

The `/design-sync` command in Claude Code still has a use: it can publish her design system to Claude instead. That requires Claude Code version 2.1.329 or later, running on her own computer, so she updates if her version is older and then runs:

```
/design-sync
```

Creating new work is unaffected. Using `/design` in Claude Code to create new designs as artifacts in Claude continues after the close.